**Q: I copied a component out of our OpenAPI file to use with Claude's structured outputs. OpenAPI schemas are basically JSON Schema, so `nullable` can stay in, right?**

No, take it out. `nullable` is an OpenAPI keyword and isn't part of JSON Schema. Structured outputs, the Claude API feature that makes Claude's response match a schema, expect you to remove keywords from outside JSON Schema before you send a raw schema in `output_config.format`.

An OpenAPI spec is still a valid place to get the schema from, and sending it as plain JSON is the intended route. It only needs cleanup first. Besides stripping `nullable` and any other keyword that JSON Schema doesn't define, set `additionalProperties` to `false` on every object and remove unsupported JSON Schema features, which return a 400 error.